**MCP tool errors in Claude Code 2.1.318**

MCP tool errors were improved in version 2.1.318 of Claude Code, Anthropic's agentic coding tool for the terminal. The change covers one specific case, a call to an MCP tool that is made before that tool has been loaded. Such a call now returns the tool's input schema, the description of the input the tool takes.